The cost of a streaming refusal that arrives midway through a Claude API response has two parts: the request's input, and the output generated before the stop. A streaming refusal is a safety classifier halting a response over a possible policy violation. This billing rule covers the case where some output has already streamed. A refusal that comes before any output is a separate case, treated under refusals and fallback pricing.